How the default HTTP client of Anthropic's public beta Rust crate `anthropic` encrypts and carries its traffic is chosen through Cargo features. To install a crypto provider for rustls yourself rather than take aws-lc-rs, choose `rustls-no-provider`. To rely on the TLS library of the system, choose `native-tls`. Either one stands in for `rustls`, the feature enabled by default. For HTTP/2, which applies only where the server supports it, the feature to enable is `http2`.